**Comparing tool groups in the Retool plugin for Claude**

The Retool plugin in the Claude marketplace does not give every kind of Retool object the same set of tools. Sorting the tool names by their verbs shows the differences. The table covers every group apart from apps.

| Object | List | Get | Other tools |
|---|---|---|---|
| Resources | `retool_list_resources` | `retool_get_resource`, `retool_get_resource_typescript_definitions` | `retool_execute_resource_typescript` |
| Workflows | `retool_list_workflows` | `retool_get_workflow` | `retool_delete_workflow` |
| Users | `retool_list_users` | `retool_get_user` | none |
| User invites | `retool_list_user_invites` | `retool_get_user_invite` | `retool_create_user_invite`, `retool_delete_user_invite`, `retool_set_user_invite_attribute`, `retool_delete_user_invite_attribute` |
| Folders | `retool_list_folders` | `retool_get_folder` | none |
| Environments | `retool_list_environments` | `retool_get_environment` | none |
| Organization | none | `retool_get_organization` | none |

User invites form the largest group, with six tools. It is the only group in the table whose names include the verbs create and set, and two of its tools concern invite attributes. Users, by contrast, have two tools, one to list and one to get.

Resources come next with four tools. Half of them mention TypeScript: one gets TypeScript definitions and the other carries the verb execute.

Workflows have three tools, adding a delete tool to the list-and-get pair.

Folders and environments match each other exactly, each with a list tool and a get tool. The organization has a single tool, `retool_get_organization`, and no list counterpart, so folders, environments and the organization account for five tools between them.